Every Friday, a QA tester at an accounting software firm reads a hundred chatbot replies beside the approved answers and marks each one right or wrong by hand. The wording rarely matches exactly, so her attempt at automatic text comparison failed.

The Claude Cookbook's retrieval augmented generation (RAG) guide hands this grading to a model, an approach called LLM-as-judge. Claude Sonnet 5.5 acts as the judge and decides whether each generated answer is correct, based on the question and the ground truth answer. In the guide's dataset those are the `question` and `correct_answer` fields. Correct verdicts divided by total questions give End-to-End Accuracy, which covers retrieval and generation together.

Two cautions apply. The guide's recorded results used Claude 3.5 Sonnet as the judge and Claude 3 Haiku for generation, so re-runs on current models will differ. A full run can also be slow and may hit rate limits depending on usage tier.